**`/simplify` and `/batch` in Claude Code**

`/simplify` and `/batch` are two slash commands that were added to Claude Code in version 2.1.63, released February 28, 2026. Both were introduced as bundled commands, meaning that they came with Claude Code itself. Running `claude --version` shows the installed version, which can be compared against 2.1.63.

```
/simplify
/batch
```